**Doesn't the built-in `claude-api` skill in Claude Code eat a huge chunk of context the moment it loads?**

It used to, but that belief is out of date. Loading the `claude-api` skill cost about 200k+ tokens of context before Claude Code 2.1.234. With that release, Anthropic brought the cost down to about 25k tokens; the changelog writes the figures as "~200k+" and "~25k". The saving came from changing when the skill's reference docs are read: they are loaded on demand. If you are on 2.1.234 or later, the smaller figure is the one that release introduced.